A newly hired marketing coordinator has a list of the tools her team uses and wants to know which of them Claude can work with. So far she has been asking coworkers one tool at a time and writing the answers on a sticky note.

Anthropic maintains a connectors directory that answers this in one place. Connectors are the links that let Claude reach outside tools, and the directory includes both kinds. Web connectors cover cloud services and applications such as Gmail, Notion, Slack, Asana, Linear and Stripe, and desktop extensions are local tools that run on a computer through the Claude Desktop app. She can search the directory and filter it by category or by type, which lets her work through her list and see what is available for each tool.